A staff engineer has to replace an old logging helper that is called all over a large codebase. His home-made plan is a spreadsheet that divides the directories into groups, which he would feed to Claude one group at a time.

Claude Code has a command built for a large change that spans the codebase: `/batch`. It decomposes the change into independent units and runs each unit in its own worktree. That replaces the spreadsheet, because the command does the splitting.

He types `/batch` at the start of a message, since Claude Code recognizes commands only there, and any text after the name is passed as arguments. `/batch` is one of Claude Code's ways to run work in parallel, alongside subagents and background agents.